A freelancer's contract on a travel-itinerary app ends today, and the lead developer wants to cut him off from the production workspace while leaving staging open for a handover. She searches for a call that removes a user from one workspace.

Her organization is on Claude Platform on AWS, where adding or removing users from individual workspaces is not available. AWS IAM policies on workspace ARNs control access instead. She grants or denies access in a policy that names the workspace's ARN:

```text
arn:aws:aws-external-anthropic:{region}:{account-id}:workspace/{workspace-id}
```

The last segment is the `wrkspc_`-prefixed ID sent in the `anthropic-workspace-id` header.

The same applies one level up. Parts of the Admin API are not available on Claude Platform on AWS, and organization membership is managed with AWS IAM rather than the Admin API. The Admin API workspace endpoints do still create, rename and archive workspaces.